A developer at a fitness studio wants his Linux class assistant to greet everyone in a live workout session as soon as it can, and to hear whatever the other apps send back.

Two delegate overrides cover this in the Linux command-channel example of the Zoom plugin (anthropics/knowledge-work-plugins). The command channel is the Zoom Video SDK's way of exchanging custom data inside a session, and `m_cmdHandler` is the example's `CommandHandler` helper.

```cpp
void onCommandChannelConnectResult(bool isSuccess) override {
    m_cmdHandler->OnConnectResult(isSuccess);
    if (isSuccess) {
        m_cmdHandler->SendToAll("{\"type\":\"hello\"}");
    }
}

void onCommandReceived(IZoomVideoSDKUser* sender, const zchar_t* strCmd) override {
    m_cmdHandler->OnCommandReceived(sender, strCmd);
}
```

The first override always reports the result to `CommandHandler::OnConnectResult`. It broadcasts the hello message only when `isSuccess` is true, since that is when the channel is ready for sending. The second override forwards every incoming command to `CommandHandler::OnCommandReceived`.